**A sluggish inventory service inside the agent loop**

*Q:* One tool in my Claude API agent wraps an old inventory service. It's slow, it sometimes hangs, and the agent asks it for the same SKU repeatedly. Options short of rewriting the service?

*A:* There are three, all in your own code. Cache the results of repeated lookups so the same SKU isn't fetched again. Add timeouts so that a hang can't hold up the loop indefinitely. Where the task allows, move the slow tool off the critical path, meaning the chain of steps the task has to wait on. For a slow custom tool, async tools are one more route: the application answers the call right away, and Claude keeps working while the tool runs.